# Decision guide: which vault credential, and how far its secret may reach

Claude Managed Agents (beta) keeps secrets in vaults. The choices below all go through one Claude API call: a POST to `https://api.anthropic.com/v1/vaults/$VAULT_ID/credentials` with `Content-Type: application/json`, `anthropic-version: 2026-10-21`, `anthropic-beta: managed-agents-2026-04-01` and `Authorization: Bearer $ANTHROPIC_API_KEY`. The `auth` object in the body is what differs.

**You hold a fixed token for an MCP server.** Choose `static_bearer`, giving the token and the server's URL. A display name and metadata are optional.

```json
{
  "auth": {
    "type": "static_bearer",
    "token": "bearer_exampletoken",
    "mcp_server_url": "https://example-server.modelcontextprotocol.io/sse"
  },
  "display_name": "Example credential",
  "metadata": {"environment": "production"}
}
```

**The MCP server uses OAuth access tokens.** Choose `mcp_oauth` instead.

**The secret belongs in the agent's outbound requests.** Choose `environment_variable`, then pick a `networking` mode:

- Pick `{"type": "limited", "allowed_hosts": [...]}` when you know the destinations. The secret is substituted only on requests to the hosts you list.
- Pick `{"type": "unrestricted"}` when the network policy of the session's Environment should be the boundary. The secret can then reach any host to which that policy permits egress.

**You chose `limited` and must write the list.** Use a bare hostname such as `api.example.com` for a single host, because entries are matched exactly against the request host. Use `*.example.com` for any subdomain, and add `example.com` separately if the agent calls it, because the wildcard doesn't match the parent domain. The list accepts up to 16 entries and rejects URLs, ports, paths and IPv6 addresses.